Batch expiry marks the end of automatic retries for schema compilation errors in Claude structured outputs. When a request inside a batch has a JSON output schema and meets the 429 `rate_limit_error` for used-up compile time or the 529 `overloaded_error` from a busy compiler, the Claude API retries it. Those attempts go on until the batch expires.